# Five misconceptions about async tools in the Claude Messages API

Async tools let an application reply to a slow tool call with a running result (`status: "running"`), send the output later as a late result, and answer Claude's calls to the declared `wait` tool in between.

**"A flag in the tool definition turns async on."** The definition has no such marker. The application chooses call by call. It can answer every call of a slow tool with a running result, or do so only when the tool is still working after a few seconds.

**"Claude has no say in it."** A developer can give the tool an input of their own, such as `run_in_background`, and reply with a running result when Claude selects it.

**"The first running result should include whatever output exists so far."** It should be brief and say that work continues. Content resembling a final outcome can lead Claude to consider the call finished, so output goes in late results. Text from sources outside the application's control is left out of that first result.

**"Once the time limit passes, the stuck job is over."** The limit bounds one wait only, and Claude may call `wait` again. To give up on a call that never finishes, the application ends it early.

**"The user has to wait until the hold ends."** A user message ends the hold. The application sends one message with the wait answer, any late results, and the user's text last. If a call remains running, Anthropic recommends adding a space and then this text to the end of the answer's `content`:

```text
If a message from the user follows that you have not answered and it needs a tool call, make that call now. Otherwise write your reply in a response with no call, even if you can only say that the work is still running. Do not call wait in that response.
```